The game studio where Lucía works runs an old npm registry over plain `http`. The Claude Code plugin she listed from it installs on her laptop but fails for a new contractor, whose npm is set up with a different default registry.

Claude Code's rule for an `npm` plugin source in `marketplace.json` explains the difference. The `registry` URL must use `https` unless it is the installing user's own default npm registry. With any other `http` registry, the install fails before npm contacts it. A tarball link given as `package` is treated the same way: over `http` it is refused unless it points at the installing user's default registry.

The exception depends on each person who installs, so Lucía's laptop qualifies and the contractor's doesn't. Serving the registry over `https` and writing an address like `"registry": "https://npm.example.com"` removes that dependence on each user's default.